**Required, conditional, degrading and optional fields compared**

The supplier-caused flag in Anthropic's claude-for-manufacturing plugin carries a root-cause finding from the `root-cause-capa` skill to the `supplier-quote-request` skill. Its contract gives each field a behavior label. Grouping the determination, supplier and evidence fields by label shows which ones the handoff insists on.

**Required outright.** The determination block needs `contract_version` (integer), `site`, `determination`, `confidence`, `ncr_ref` (the originating NCR, or nonconformance report), `is_leading_candidate` (whether this causal chain was top-ranked or lower) and `competing_candidates` (the other candidate causes and their standing). The supplier block needs `part_number` / `part_number_verbatim`, `supplier_id` / `supplier_id_verbatim` and `supplier_name`. The evidence block needs `evidence_for`, with each item citing its source, `evidence_against`, which must be present even as an empty list, and the boolean `escape_occurred`, which says whether nonconforming parts reached a customer.

**Required under a condition.** `part_revision` can be null but is required for sourcing; a flag with no revision blocks rather than degrading. `uom` is required with `qty_affected`.

**Marked "Degrades".** Six fields carry this label:

| Field | What it records |
|---|---|
| `capa_ref` | The 8D, where drafted; may be null |
| `lot_number` / `lot_number_verbatim` | The implicated material lot |
| `purchase_order` | The PO the lot arrived on |
| `qty_affected` | A number, paired with `uom` |
| `lot_clustering_observed` | Whether failures clustered by material lot |
| `recurrence` | One of four enum values |

The `recurrence` values are `first_occurrence`, `recurrence_prior_capa_held`, `recurrence_prior_capa_failed` and `no_searchable_history`.

**Optional.** Only `received_at`, a timestamp with zone or null, has this label.